Owen, a product manager at a travel-booking company, has read legal checklists that treat every issue as a worst case. His own legal team clears familiar issues quickly, and he wants a review that reflects how they really decide.

The launch-review skill in the product-legal plugin of Anthropic's claude-for-legal repository calls the team's risk calibration table "the difference between this skill and a generic checklist." That table records what blocks a launch at this company and what is only FYI. The skill tells Claude to match the team's actual practice, and it gives an example. If the table says "new data collection → PIA, ships in 1-2 days," the review should not say "this might require a full DPIA and regulatory consultation." A PIA is a privacy impact assessment, and a DPIA is a data protection impact assessment.